An engineer building a code review bot on Azure wants to hand Claude a large repository in a single request, roughly 600,000 tokens of source. The prototype uses Claude Haiku 4.5, and the engineer has started writing logic to chop the repository into pieces.

The limit at work is the context window, the number of tokens a model can work with in one request. On Claude in Microsoft Foundry, two models have a 200k-token window: Claude Haiku 4.5 and the deprecated Claude Opus 4.5. Every other Claude model available on Foundry has a 1M-token window.

Deploying a different model removes the need to split this repository. Claude Haiku 5.5 (default deployment name `claude-haiku-5-5`) and Claude Sonnet 5.6 (`claude-sonnet-5-6`) both have the 1M-token window on Foundry. The bot then passes the new deployment's name in the `model` parameter.